Claude Security has a repository size limit of 50 GB. The product, which watches codebases for security vulnerabilities and suggests patches for human review, doesn't support any repository over that size. It is available in beta to users on Enterprise plans. Check the size of each repository against 50 GB before adding it to a Claude Security project.